An administrator at an engineering consultancy has stopped Claude Desktop from updating itself, and he wonders whether that rule is already in force in the moments after launch, before fresh settings arrive.

With the Enterprise Admin Console, Claude Desktop 2.7032.0 and later keeps an on-device copy of part of the last downloaded configuration and applies it at launch. The copy holds:

* The organization's ID and name
* The **Block essential telemetry** and **Block nonessential telemetry** switches
* The **Microsoft 365 native sign-in broker** and **Default Quick Entry shortcut** settings
* Some restrictions, such as **Block nonessential services** turned on or **Allow local MCP servers** turned off

His rule depends on the version. **Block auto-updates** turned on is among the saved restrictions only from Claude Desktop 7.37095.0, so he should check which release his devices run.